To catch dangerous shell commands such as `rm -rf`, `chmod 777` or `dd if=` in a Claude Code session, one suggested regex is `rm\s+-rf|chmod\s+777|dd\s+if=`. To catch the use of specific tools, namely npm and pip installs, the suggestion is `npm\s+install\s+|pip\s+install`. These two expressions are the Bash pattern tips in the `/hookify` command file of the hookify plugin, found in Anthropic's claude-plugins-official repository. Either one goes in the `pattern` field of a rule whose frontmatter sets `event: bash`.